The `anthropic` Python package provides `AnthropicFoundry`, the client class for Claude in Microsoft Foundry. For API key authentication, construct it with `api_key` and `resource` (your Foundry resource name), then call `client.messages.create` with `model`, `max_tokens` and `messages`. The `model` value is the deployment name, here a Claude Opus 5.6 deployment that kept its default name.

```python
import os
from anthropic import AnthropicFoundry

client = AnthropicFoundry(
    api_key=os.environ.get("ANTHROPIC_FOUNDRY_API_KEY"),
    resource="example-resource",
)

message = client.messages.create(
    model="claude-opus-5-6",
    max_tokens=1024,
    messages=[{"role": "user", "content": "Suggest a title for a short story."}],
)
print(message.content)
```